**Q: I'm new to Anthropic's legal plugins and not sure what to type. If I just ask something like "what else is out there," is any part of the legal-builder-hub plugin meant to pick that up?**

Yes. That phrase is one of the triggers listed for the related-skills-surfacer skill in the legal-builder-hub plugin, from Anthropic's claude-for-legal repository. The skill's description says to use it when the user says "is there a community skill for this" or "what else is out there," or asks for skill recommendations. The description also says that it runs passively as part of other plugins' workflows. That passive route depends on each of those plugins declaring a Stop hook that calls the skill, which is not wired by default.